**What do I type after `claude plugin install` for a plugin from my own Claude Code marketplace? The folder path?**

You pass an install id, which is built from two names in `marketplace.json`, the marketplace's catalog file. Take the plugin entry's `name`, add an `@`, then add the marketplace's `name`. For an entry named `my-first-plugin` in a marketplace named `my-marketplace`:

```bash
claude plugin install my-first-plugin@my-marketplace
```

In a terminal, a successful install prints:

```
✔ Installed plugin: my-first-plugin@my-marketplace (scope: user)
```

Register the marketplace beforehand. For a local directory, that's `claude plugin marketplace add ./my-marketplace`.